**Q: People get added to Claude for Government from our directory, and I'm tired of setting each person's seat and role by hand. Can that be automatic?**

Yes, that is the job of the **Group mappings** page in the Claude for Government organization admin portal. It maps directory groups to seat tiers and roles, so users added through your directory land in the right place automatically. The seat tier decides which models a member can use and how much, and the role decides what the member can manage.

The Group mappings tab appears in the navigation only when it applies to your organization, so it may not be there for you. The SCIM provisioning connection itself is configured at the tenant level, on the tenant portal's Identity and access page.